# Elicitation, widgets and plain tools compared

A tool on a Model Context Protocol (MCP) server sometimes needs input from the user partway through a call, or needs to display something richer than text. The `build-mcp-server` skill in Anthropic's mcp-server-dev plugin separates three cases.

| | Elicitation | MCP app widgets | Plain tool |
|---|---|---|---|
| Suits | Picking from a list, entering a value, confirming | Charts, custom pickers with search, live dashboards | Neither need |
| Mechanism | Server sends a flat JSON schema and the host renders a native form | Iframe-based UI | Returns text or JSON |
| UI packages | None, and no UI code | `@modelcontextprotocol/ext-apps` | Not applicable |

**Elicitation** is native to the MCP spec and lets a user confirm, choose an option or fill in a short form. Its weakness, according to the skill, is that host support is new: Claude Code shipped it in v2.1.76, and Desktop support is unconfirmed. The SDK throws if the client does not advertise the capability. A server should therefore always check `clientCapabilities.elicitation` first and keep a fallback ready, following the canonical pattern in `references/elicitation.md`.

**Widgets** are handled by the companion `build-mcp-app` skill. The advice is to escalate from elicitation to widgets when a tool needs any of the following:

- nested or complex data
- scrollable or searchable lists
- visual previews
- live updates

A yes-or-no confirmation fits elicitation under these rules, while a picker with a search box belongs with widgets.